**Q: Uber has spent years on engineering infrastructure, so I assume its CTO thinks it can absorb all the code that AI agents will write. Right?**

No, he said the opposite. On Office Hours with Boris Cherny, the claude.com series hosted by the creator of Claude Code, Uber CTO Praveen Neppalli Naga put it this way: "We spent the last 10 years building infrastructure based on human volume. It's not going to scale for the volume of agent diffs that's going to follow." Agent diffs are code changes produced by AI agents. His point is that systems sized for human output will not handle the quantity he expects from agents.